**Confirming what an MCP tool returned**

"Success", shown with the document's text, is what appears when the Claude Academy example tool `read_doc_contents` is run with "deposition.md" as the document ID. Any content that a tool returns and any success message are displayed this way after a run, so a developer can see what a Model Context Protocol (MCP) server sent back. The display belongs to the MCP Inspector, built into the Python MCP SDK.